**What structure survives redaction of Claude Code managed settings**

Environment variable names, plugin IDs, and the number of items in a list all remain visible after Claude Code redacts managed settings for telemetry; each list item is then redacted individually under the usual rules. Two cases lose more structure. `vimInsertModeRemaps`, like any setting whose entries the schema doesn't type, collapses to one `"[REDACTED]"`, and `sandbox.ignoreViolations` drops its command patterns to become a list of path lists. The output is the `managed_settings.settings` attribute of the `claude_code.managed_settings_resolved` OpenTelemetry event, which needs `OTEL_LOG_MANAGED_SETTINGS=1` and v2.1.274 or later.